**Replacing a pasted style guide with a proper setup**

Every time Aiko, a senior designer, starts a project in Claude Design, she pastes in the same paragraph about fonts and colors. Her colleagues keep their own slightly different copies.

A design system replaces this habit, because it keeps the organization's Claude Design projects true to its brand, typography, color palette, and component patterns. On a Team or Enterprise plan, Aiko sets one up in four steps:

1. Ask an Owner to turn on Design systems in Organization settings > Artifacts, if it's off.
2. Gather brand assets, such as codebases, slide decks, or other design references.
3. Create the design system from a chat or from Claude Code.
4. Validate that Claude generates designs consistent with the brand.

Afterwards, only an Owner or Primary Owner can share it with everyone in the organization or set it as the default.